**If I ask the doctor skill in the incident.io plugin to check our setup, it will repair whatever it finds broken, right?**

No, it stops at the diagnosis. The `doctor` skill in the incident.io plugin for Claude reviews the health of your incident.io agent estate, meaning your plugins, skills and connections. It then says what to fix, "without fixing anything itself", in the words of the plugin's listing. A check with `doctor` therefore tells you which problems need attention and leaves the repairs as a separate step. Setting up and troubleshooting incident.io extensions is covered by another skill in the same plugin, `extensions`.